Two organization members who use Claude Desktop under the same computer login can see one another's conversations. The way to avoid this is a separate computer login for every user, arranged before anyone first signs in. It is one of the device preparation checks for the Enterprise Admin Console, where Anthropic hosts an organization's Claude Desktop 3P configuration.